# Questions and answers: MCP surprises in the Claude Agent SDK

These answers apply to agents that use MCP (Model Context Protocol) servers through the Claude Agent SDK.

**My tool succeeded, so why did the agent get an error message containing a file path?**
The result was too large. The SDK shares Claude Code's MCP output limits: once a successful result without image content passes 25,000 tokens, Claude Code stores it in a file and substitutes an error message that names the path. The agent can then read the file in portions.

**I raised `MAX_MCP_OUTPUT_TOKENS`. Why is the output still going to a file?**
That environment variable moves only the token limit. Successful text results over 50,000 characters are saved to a file regardless, unless the tool declares the `anthropic/maxResultSizeChars` annotation.

**What does this Node.js warning mean?**

```text
Tool "<name>" on SDK MCP server "<server>" was left out of the server's tool list, because its input schema cannot be converted to JSON Schema
```

It comes from the TypeScript SDK, carries the code `CLAUDE_SDK_MCP_TOOL_SCHEMA_UNCONVERTIBLE`, and concerns a server built with `createSdkMcpServer()`. The named tool was omitted from that server's listing. Read on past the first sentence, because the warning continues with the conversion error's message, if it has one, and then states what to check and change.

**My server is slow to start. Is a longer timeout the only fix?**
No. Raising `MCP_TIMEOUT` (milliseconds) extends the 30-second default connection timeout for stdio, HTTP, and SSE servers in `options.mcpServers`. You can also pre-warm the server before the agent starts, look in its logs for what slows initialization, or pick a lighter-weight server where one exists.